# Worked example: planning cost and time for a batch of long reports

A team wants twelve long technical reports, each drawn from the same large reference text. They choose the Message Batches API, which handles Messages requests asynchronously, with Claude Opus 5.5 and extended output. Extended output is a beta, enabled by the `output-300k-2026-03-24` header, that allows `max_tokens` up to 300,000 in a batch request.

**Step 1: apply the discount.** Suppose, as an illustration, the team's token usage would cost $100 at standard API prices. Batch usage is discounted 50 percent, so the estimate becomes $50. No token category needs separate treatment, because the discount reaches input, output and any special tokens.

**Step 2: account for extended output.** Standard batch pricing applies to the longer responses, so the team uses ordinary batch rates.

**Step 3: treat caching as a possible saving.** Prompt caching can be used in batches, and its discount can stack with the batch discount. The team marks the shared reference text with the same `cache_control` block in all twelve requests. They leave the saving out of the committed budget, since cache hits are best-effort when asynchronous requests can be processed concurrently and in any order.

**Step 4: schedule.** Generating a single 300,000-token response can exceed an hour. The team plans around the 24-hour processing window and does not promise the reports for the same afternoon.

**Step 5: set a download deadline.** If the batch's `created_at` falls on March 1, the 29 days of result availability run out on March 30. A later `ended_at` does not extend that date, so the team downloads the reports soon after processing ends.